Lucia closes the books for October on November 1, reruns the same usage query a few days later, and finds slightly different totals. Such revisions are normal for the Claude API's Get Token Usage By Dimension endpoint (`GET /v1/organizations/analytics/usage`). Its data is typically refreshed every 4 hours. Values can also be revised as late events arrive and reconciliation runs, until about 7 days after the end of the calendar month the usage falls in. The window depends on the month, so even values for October 1 can change until about November 7. Lucia can treat her November 1 pull as provisional and fetch the October figures again once that date has passed.

The endpoint is in beta. It accepts an API key with the `read:analytics` scope or an Admin API key, and it returns a 400 error for organizations with HIPAA readiness enabled.